# The Expected Project Layout for the Zoom Video SDK on Windows

The Zoom plugin, a partner-built Claude plugin in the GitHub repository anthropics/knowledge-work-plugins, helps with planning, building and debugging Zoom integrations. Its Video SDK skill includes a Windows build errors guide, and that guide shows how a Zoom Video SDK for Windows project is expected to be arranged on disk.

```
YourProject/
├── SDK/
│   ├── bin/           # DLLs (copy to output)
│   │   ├── sdk.dll
│   │   ├── *.dll      # Many other DLLs
│   ├── h/             # Headers
│   │   ├── zoom_video_sdk_api.h
│   │   ├── zoom_video_sdk_interface.h
│   │   ├── zoom_video_sdk_delegate_interface.h
│   │   ├── zoom_sdk_raw_data_def.h
│   │   └── helpers/
│   │       └── *.h
│   └── lib/           # Libraries
│       └── sdk.lib
├── YourProject.cpp
├── YourProject.vcxproj
└── config.json
```

At the top level, the `SDK/` folder sits beside three files: the C++ source file ending in `.cpp`, the Visual Studio project file ending in `.vcxproj`, and `config.json`. Inside `SDK/`, three subfolders divide the SDK's files by kind.

The first subfolder, `bin/`, is for DLLs. It holds `sdk.dll` together with many other DLLs, and these are meant to be copied to the directory where the build writes its output.

Headers go in the second subfolder, `h/`. Four are named in the layout: `zoom_video_sdk_api.h`, `zoom_video_sdk_interface.h`, `zoom_video_sdk_delegate_interface.h` and `zoom_sdk_raw_data_def.h`. A nested `helpers/` folder contains further `.h` files.

The third subfolder, `lib/`, is for libraries and contains `sdk.lib`, which the project has to link.

The Visual Studio settings that the guide recommends point at these same folders. `$(SolutionDir)SDK\h` and `$(SolutionDir)SDK\h\helpers` are listed as additional include directories, `$(SolutionDir)SDK\lib` is listed as an additional library directory, and a post-build event copies the contents of `$(SolutionDir)SDK\bin` into `$(OutDir)`.